**`recurrence`: a nested object in a Claude tool schema**

`recurrence` is the optional field of `create_calendar_event`, Anthropic's sample Claude API tool, that demonstrates an object nested inside an `input_schema`. It has its own `"type": "object"` and its own `properties`. Within it, `frequency` is an `enum` of `"daily"`, `"weekly"` and `"monthly"`, and `count` is an integer with a `minimum` of 1.

```python
"recurrence": {
    "type": "object",
    "properties": {
        "frequency": {"enum": ["daily", "weekly", "monthly"]},
        "count": {"type": "integer", "minimum": 1},
    },
},
```

The field is optional because the schema's `required` list contains only `title`, `start` and `end`.